**Pull requests but no commits?**

*CMEK org. One developer's user activity record: `pull_request_count` nonzero, `commit_count` zero, `lines_of_code` zero. Claude Enterprise Analytics API bug?*

This fits a known limitation with customer-managed encryption keys (CMEK). In `claude_code_metrics.core_metrics`, `commit_count` and `lines_of_code` (lines added and removed) can be zero. Don't lean on `pull_request_count` either: it can be lower than the real number of pull requests.

Skill counts have a related gap. When a user starts a skill in Claude Code or Cowork by typing a slash command such as `/skill-name`, that use is missing from skill usage and from Cowork skill counts in user activity. A skill that Claude invokes without a slash command is still counted. Avoid these numbers when measuring Claude Code or Cowork use.